A dog-walking app has developers in two countries, and one of them reports a blocked security sign-off with an error shown in a language the other cannot read. Matching the text word for word is not an option.

On the Security posture page in claude.ai, wording and language can vary, but the moment a comment-related message appears also separates the two kinds. The useful question is whether **Attest** could be clicked. If nothing showed on the attestation beforehand and the message came only after clicking **Attest** in the dialog box, it is the message about a comment that the page no longer shows for the organization: contact the Anthropic account team, and neither retry nor clear first. If the message was already on the attestation and in the dialog box, with **Attest** unavailable, a comment couldn't be loaded: reload, try again, and do not clear.